# Worked example: an overdue refresh and a departed custodian

This example uses the `legal-hold` skill from the litigation-legal plugin in Anthropic's claude-for-legal repository. A legal hold tells custodians to preserve relevant material, and a refresh periodically reaffirms it. The matter slug, names and dates below are illustrative.

Suppose a matter called `supplier-dispute` has this entry in the matter log, `_log.yaml`:

```yaml
legal_hold:
  issued: true
  issued_date: 2025-01-15
  scope: "Supply contract communications"
  custodians: [custodian-a, custodian-b, custodian-c]
  last_refresh: 2025-01-15
  next_refresh: 2025-07-15
  released: null
```

On 2025-08-01, counsel runs `/legal-hold --status`. The report opens with its "Active holds" table, which has a column each for issue date, last refresh, next refresh, custodian count and status (ok, refresh due or overdue). The row for this matter shows 2025-01-15 as both issue date and last refresh, 2025-07-15 as next refresh, 3 custodians, and a status of overdue.

Because `next_refresh` is earlier than today, the slug also appears under "Refresh overdue" in the report's "Attention" section.

No refresh notice has gone out on its own. The skill does not auto-refresh without review, even once the `next_refresh` date arrives. Counsel runs `/legal-hold supplier-dispute --refresh` and reviews any scope changes before the refresh notice is sent.

During the refresh, counsel notes that `custodian-c` has left the company. The skill flags the departure so that IT can preserve that person's material at system level. Its involvement stops at the flag and the notice: it does not reach into systems or enforce preservation, which remains with IT and the custodians.